A hospital system's litigation counsel built a proof table during discovery and now asks whether it must be redone for trial. The `/claim-chart` skill in Anthropic's claude-for-legal repository treats phase as changing only the framing of the output; the chart itself is the same. The phases it lists are pre-filing, pleadings, discovery, MSJ, trial prep and post-trial.

Phase is one of four intake items common to the skill's patent and civil modes. The others are side, jurisdiction or forum, and any existing chart, which Claude loads when the user runs `--review`.

Side has a more substantive effect. Whether the user is asserting or defending flips the burden in civil mode, and in patent mode it flips the infringement/invalidity framing. Counsel should expect Claude to ask which side the hospital is on.